Requests in the Sign in with Claude beta on Claude Platform are written as plain HTTP calls, whatever the language, since `auth.claude.com` falls outside every SDK. A Python back end therefore needs an HTTP client and a way to compute the PKCE challenge. Anthropic's examples fill those roles with `httpx` and with `create_s256_code_challenge`, a function imported from `authlib`:

```python
from authlib.oauth2.rfc7636 import create_s256_code_challenge
```